`AnthropicAWS`, `AnthropicAws`, `AnthropicAwsClient` and `Anthropic::AWSClient` all name a client for Claude Platform on AWS, each in a different SDK language: Python, TypeScript, C# and Ruby, in that order. Python and Ruby write `AWS` in full capitals, whereas TypeScript and C# write `Aws`. Ruby code that uses `AwsClient` fails with a `NameError`.